**Got a vault ID. How do I read its details, and is editing it a PATCH or a PUT?**

Neither one: in the Claude Managed Agents API, updating a vault is a `POST`. Reading and updating use the same path and differ only in method.

```
GET  /v1/vaults/{vault_id}    GetVault
POST /v1/vaults/{vault_id}    UpdateVault
```

GetVault returns the details of that one vault, the container in which Anthropic manages credentials for you, and UpdateVault changes it. Note the ID in the path, because `POST /v1/vaults` with no ID is CreateVault. In the Python and TypeScript SDKs these two calls are `client.beta.vaults.retrieve` and `client.beta.vaults.update`. Over raw HTTP, include the beta header `anthropic-beta: managed-agents-2026-04-01`.